EFS, short for Enterprise Frontier Safeguards, has beta status. A company uses it under its agreement with Anthropic. Examples of that agreement include the Internal use only terms, the Commercial Terms of Service (https://www.anthropic.com/legal/commercial-terms), and the Service Specific Terms (https://www.anthropic.com/legal/service-specific-terms). The beta status also applies when a company sets up EFS for the organization in which its staff use Claude.